"Metric Definitions and Benchmarks" is a reference inside the performance-report skill of the marketing plugin in Anthropic's knowledge-work-plugins repository. It holds six tables: email marketing, social media, paid advertising (search and social), SEO/organic search, content marketing, and overall marketing/pipeline. Every metric comes with a definition and a note on what it tells you. A benchmark range column appears only in the email marketing table.